Sandboxes that are still running after their network policies have been deleted are the result of a careless teardown of self-hosted Claude Managed Agents (beta) on Kubernetes. To avoid that state, the dispatcher has to be stopped and the sandboxes deleted before the `cma-sandboxes` chart is removed, in the sequence that its install guide gives under Removal. The shortcut that causes the problem is running `helm uninstall` alone.